**Q: We deny `Read(./.env)` under `cli` in our Claude apps gateway policy, so people using Claude Desktop's Code tab are blocked too, right?**

No. When a Claude apps gateway policy keeps its Claude Code settings under the legacy `cli` key, Claude Desktop's Code tab receives only derived settings, and a scoped rule like `Read(./.env)` does not stop a user there. The rule is enforced in the terminal, the VS Code and JetBrains extensions, and the Agent SDK.

If the gateway finds `cli` in a policy that also has a `desktop` key, it warns at boot and starts anyway, so a successful start doesn't show that the Code tab is covered. To reach the Code tab, switch to the `code` key (Claude Code v2.1.296 or later on the gateway server), which also needs a `desktop` key and setup on users' machines.